Commands that travel over the bridge between JavaScript and native code in a Zoom Virtual Agent Android integration have to be routed. In the samples observed by the Android reference map of the partner-built Zoom plugin's virtual-agent skill, that routing centers on JSON payloads, and the name attached to them is `commonHandler`. A developer who wants to trace how the Android samples direct bridge commands would therefore look at the `commonHandler` JSON payloads.